**New models come with published benchmark scores. Can't I just read those to decide whether one is better for my lab work?**

Public scores say little about your own work, and new models come out often, so AI Fluency for Scientists (beta) on Claude Academy has you build a personal benchmark of five tasks. It gives you a repeatable way to measure whether AI is getting better at the tasks you care about, and the course also has you decide in advance what you will do when it is. With the benchmark in hand, you can tell in minutes whether a newly released model is better at your work.